Keyword, event, date, and person are the four ways a Claude user can look for imagery that fits a real-world moment (editorial content) or a piece of brand-driven creative work. The search reaches across Getty Images' full library, which spans photography, illustrations, and footage. This capability is claimed in the Claude marketplace listing for the Getty Images MCP server, the integration that connects Claude to that library.